**Asking for the answer, not the rows**

The point of moving a large CSV into a sandbox is that only the answer reaches Claude's context window, so the prompt should request exactly that. Anthropic's cost optimization cookbook follows its ledger question with this wording: "Write a single pandas snippet that reads the mounted CSV, filters, and prints only the numeric total. Do not preview, describe, or print any rows or columns of the data itself." The instruction accompanies a file uploaded through the Files API and mounted into the Claude API's code execution tool.